A student teacher pastes in a math lesson handed down by her mentor. It has no publisher name or curriculum reference, and she does not mention one, though its discussion routine might look familiar to someone who knows the major curricula.

Anthropic's k12-lesson-differentiation skill (anthropics/k12-teacher-skills) counts a curriculum as confirmed only when the teacher explicitly names it or the uploaded lesson references it. Here it is unconfirmed, so the rule the skill labels P9 applies. Claude is told never to name a specific curriculum, module, unit number, lesson number or proprietary routine name, even if it is recognizable from training. The ban covers the output documents and every chat message. Claude describes the move in generic terms instead, such as "a compare-strategies discussion." The source lesson and Learning Commons Knowledge Graph data inform the design without being cited.